For figures expressed per share, three metrics are on offer: earnings per share (EPS), book value per share and dividend per share. For valuation there are five ratios, namely price-to-earnings (P/E), price-to-book (P/B), price-to-sales (P/S), enterprise value to EBITDA (EV/EBITDA) and price/earnings-to-growth (PEG). Both groups are calculated and interpreted by analyzing-financial-statements, the custom financial ratio skill for Claude in Anthropic's claude-cookbooks GitHub repository.